A logistics firm already buys its compute through Microsoft Foundry and is adding a streaming assistant for dispatchers. The developer wonders whether replies can be halted partway on that platform, or whether the cleanup code from a Claude API prototype can be dropped.

The code stays. Streaming refusals, where safety classifiers stop a response for a possible policy violation, are available in the Messages API for all models on Microsoft Foundry. The same holds on Amazon Bedrock, Amazon Bedrock (bedrock-runtime), Claude Models on Google Cloud (Anthropic managed) and Claude Models on Google Cloud (Google managed). When the stream ends with `stop_reason` `"refusal"`, the assistant replaces the partial text with a message and removes the declined turn from history.

Managed Agents isn't listed for streaming refusals on these five platforms. It is listed, in beta, on the Claude API and Claude Platform on AWS.